**Why the cost chart lags behind the event list**

Amara, an engineering manager, watches a dashboard while a colleague demonstrates an agent built on the Claude Agent SDK. Prompts and tool results appear within seconds, but the token and cost counters sit still for most of a minute. She suspects the metrics pipeline is broken.

What she sees matches the default schedule. The Agent SDK runs the Claude Code CLI, which exports three independent OpenTelemetry signals in batches. Metrics, the counters for tokens, cost, sessions, lines of code and tool decisions, go out every 60 seconds by default. Log events and traces go out every 5 seconds. Traces are in beta and need `CLAUDE_CODE_ENHANCED_TELEMETRY_BETA=1` in addition to `OTEL_TRACES_EXPORTER`.

If the team wants fresher counters, they can lower `OTEL_METRIC_EXPORT_INTERVAL`, for example to `"1000"`. The matching variables for the other signals are `OTEL_LOGS_EXPORT_INTERVAL` and `OTEL_TRACES_EXPORT_INTERVAL`.